**Q:** I use srt on Linux with `filesystem.disabled` but keep credential masks on. I suspect cross-device link errors can still show up even though writes aren't restricted. Is that so?

**A:** They can. In Anthropic Sandbox Runtime (srt), a wrap with no write restrictions binds the whole tree writable, the same shape as `allowWrite: ["/"]`. That covers `filesystem.disabled` with credential masks still in force, and a library caller passing no write config while a `denyRead` entry or a mask still seeds a pin (a mountpoint on an ancestor of a protected path that blocks renaming or removing it). Such a wrap gets the same pins and the same writable covers on top-level directories, so the `EXDEV` boundary between top-level directories like `/tmp` and `/home` applies there too.